A terminal helper that reports today's weather in Chicago needs fresh web data and should display words as soon as Claude Opus 5.6 produces them. With the Anthropic Python SDK, a single streaming call to the Messages API covers both needs:

```python
import anthropic

client = anthropic.Anthropic()

with client.messages.stream(
    model="claude-opus-5-6",
    max_tokens=1024,
    tools=[{"type": "web_search_20250305", "name": "web_search", "max_uses": 5}],
    messages=[{"role": "user", "content": "What is the weather like in Chicago today?"}],
) as stream:
    for text in stream.text_stream:
        print(text, end="", flush=True)
```

The `web_search_20250305` tool entry supplies the search, and the incremental output comes from looping over `text_stream` on the object that `client.messages.stream()` opens.